# Briefing: the limits of the reg-feed-watcher skill

Anthropic's claude-for-legal repository includes a regulatory-legal plugin whose reg-feed-watcher skill pulls regulatory feeds and filters them by materiality, meaning how much an item matters under the user's own threshold. The skill states three things that it does not do.

**It does not read everything in full.** Its job is to classify each item into a tier and to enrich items with details such as a one-line summary and a link. Deep reading is kept for whatever survives the materiality filter.

**It does not adjust the threshold.** When the filter lets through too much or too little, the correction belongs to the user, who edits `~/.claude/plugins/config/claude-for-legal/regulatory-legal/CLAUDE.md`.

**It does not depend on TR or CourtListener.** In the skill's words, "Free feeds are the baseline; paid feeds add depth."

The first two limits are connected, because the threshold decides which items earn close reading and the skill leaves that setting alone. A related rule covers the case where no threshold was ever entered. Claude is told to fall back to the default tiers and to disclose this by appending the following note:

> "This output used the default materiality tiers because your configuration doesn't have custom thresholds set. Tune them with `/regulatory-legal:cold-start-interview --redo` or by editing `~/.claude/plugins/config/claude-for-legal/regulatory-legal/CLAUDE.md`."

An empty threshold therefore does not end the feed check. The run proceeds on defaults, and the user has two ways to supply custom thresholds: the setup interview with `--redo`, or a direct edit to the configuration file.